**What a Claude chat shows after its document changes**

Revising a document after attaching it to a conversation doesn't leave Claude with an outdated copy, because the chat keeps pulling the latest version from Drive. Losing access has a different effect: the preview disappears and the user can't see the contents in those earlier conversations, though the conversation history stays. This is how Google Docs added with Claude's Google Drive connector behave.